**Briefing: prompts and Skills within a larger Claude workflow**

**Subject.** Anthropic's guide "Skills explained," dated March 5, 2026, compares prompts, the natural-language instructions given during a conversation, with Skills, folders of instructions, scripts and resources that Claude loads when relevant.

**The distinction.** The guide calls prompts reactive and ephemeral. They fit one-time instructions, immediate context and back-and-forth conversation. Skills are described as proactive, because Claude knows when to apply them, and as persistent across conversations, which suits procedures or expertise needed repeatedly. The two complement each other: Skills lay down foundational expertise, and prompts supply the specific context and refinement for each task.

**The pairing in an example.** The guide's research agent is asked how the top three competitors are positioning their new AI features. The competitive-analysis Skill provides the analytical framework, and a prompt narrows the work with "Focus especially on enterprise customers in healthcare". Three other building blocks take part in the same request:

- Project context gives Claude the uploaded research documents and project instructions.
- Connections over MCP (Model Context Protocol, an open standard linking AI assistants to external systems) search Google Drive and pull GitHub data.
- Subagents, which are self-contained agents running in Claude Code in this example, gather industry data and review technical implementations.

**First steps on Claude.ai.** The guide tells Claude.ai users to turn on Skills under Settings → Features and to create a first project at claude.ai/projects. It then suggests an analysis task as the place to try project knowledge and Skills together.